Visitors using a museum guide chat often pause for lunch. The app remembered that a backup model had taken over a conversation and assumed this held for the whole day, which mislabeled some afternoon replies. The behavior behind it is sticky routing in the Claude API's server-side fallback beta (`server-side-fallback-2026-07-01`): once a fallback model has answered a refused request, later requests in that conversation that set `fallbacks` go straight to it. That lasts about 1 hour, and the clock starts from the latest request it served, so a two-hour break outlasts it.

Even inside the hour there is no guarantee. Sticky routing is best effort, and the requested model can run again on any turn. The guide should drop its remembered value and read the response's top-level `model`, which names the model that produced the returned message, handling either possibility.